**Telling apart `claude mcp add`, the `command` field, and `/name`**

When Claude Code starts a stdio MCP server, it launches the executable specified in that server's entry, in a field named `command`. Separately, something like `claude mcp add` is a subcommand of the `claude` CLI. Both share a word with the reusable instructions you invoke in the prompt by typing `/name`, for example `/model`, but neither is related to those prompt commands.